# Pull request: stop stripping per-turn reminders from Claude API history

**Problem.** Our coding agent runs on Claude Fable 5.2, which has preserved thinking: a `thinking` block stays valid only while the conversation before it is sent back unchanged. The agent injected a reminder such as "Two files are unsaved" and removed it on the following request. Deleting a reminder that was already sent is an edit like any other, and so is rewording it or rebuilding it from current state. The reasoning after each reminder was being invalidated.

**Change.** Reminders are now append-only. The Python builder adds a new turn-scoped system message after the `tool_result` message it concerns:

```python
messages.append({
    "role": "system",
    "clear_at": "next_user_message",
    "content": f"{unsaved} files are unsaved.",
})
```

The count is formatted once, at append time. Requests enable the beta `mid-conversation-system-clear-at-2026-08-21`, which `clear_at` requires.

**Does the history get more expensive?** Not on this path. After a message is cleared it renders nothing and adds zero input tokens. It still belongs to the record that thinking is checked against, which is why old copies are kept to the byte.

**Fallback.** When the beta is switched off, the reminder becomes a `text` block inside the user message, positioned after its `tool_result` blocks. Earlier copies are left alone there too. A stale count in an old copy needs no correction, since Claude Fable 5.2 acts on the newest reminder.

**Removed.** The helper that deleted last turn's reminder and the helper that refreshed reminder wording are both gone.

**Note for reviewers.** If this agent is pointed at Sonnet 5.5, it must not send a reminder after every tool result, either as a system message or as a `text` block.